Resource control policies (RCPs) can be used by an AWS organization to block outside accounts, and that matters when planning an Amazon S3 bucket for Enterprise Frontier Safeguards (EFS, in beta) on Claude Platform. Anthropic reads and writes the bucket, and its AWS account sits outside the customer's AWS organization. A customer with such RCPs in place should ask early for an exception for Anthropic's AWS account.